When the value that should reach an HTTP header sits deep inside an MCP tool's arguments instead of among its top-level properties, the server author does not need to move it up. A property at any depth of the tool's `inputSchema` may be designated for header mirroring with `x-mcp-header`. This allowance is part of SEP-2243, the Model Context Protocol proposal on header standardization for the Streamable HTTP transport, created 2026-02-04 and marked Final; its text leaves out any changes made to the protocol afterward.